An interior-design assistant must remember, late in a session, that the client ruled out dark wood near the start. Its team adopted a way of uploading only new messages to the Claude API, found that it excluded their method of shrinking old history, and took the replacement offered for it. Timings improved, and they are ready to ship on last month's quality scores.

Those scores describe a different setup. A message thread, which lets calls after a conversation's first send only new messages, can exclude a lever such as context editing (clearing older content on the server) or compaction (summarizing it). Whatever is used in that lever's place changes what the model reads.

Recall, the ability to use details from earlier in the conversation, therefore has to be checked on the eval again with the thread and the substitute in place. The dark-wood preference makes a fitting test case.